**Q: I've written plenty of adverse event language but less on "unanticipated problems." Per the template in Anthropic's clinical-trial-protocol skill, which research does that reporting cover, and what follows when one occurs?**

According to 8.4.1 of `FDA-Clinical-Protocol-Template.md` in the anthropics/healthcare repository, reporting of unanticipated problems (UPs) applies to non-exempt human subjects research conducted or supported by the Department of Health and Human Services (HHS). An incident, experience or outcome that meets the UP definition will generally warrant considering changes to the protocol or the consent, in order to protect the safety, welfare or rights of participants or others. Other UPs may instead warrant corrective actions at a specific study site.